A platform engineer is setting up a tunnel on a new host and needs the secret that lets the tunnel run. She has the tunnel's ID but no copy of the secret itself.

The Claude API's Tunnels API has an endpoint for this, called Reveal Tunnel Token: `POST /v1/tunnels/{tunnel_id}/reveal_token`. She puts the tunnel's ID (`tnl_...`) in the path, and the response contains the tunnel's connector token, the value used to run the tunnel. That token has to be handled as a credential.

The Tunnels API is in research preview, so her request must carry the header `anthropic-beta: mcp-tunnels-2026-06-22`, and she should expect that the API may change without a deprecation period.